`evaluation.type` has the known values `always_allow`, `always_ask` and `auto` on Claude Managed Agents tool-use events, and `reason_code` has the known values `high_risk` and `indeterminate`. The first names the permission policy behind an outcome, and the second gives the reason for an `ask` or `deny` under `auto`. Write your client so that it tolerates a value of either field that it doesn't recognize, rather than treating these lists as closed.